**Q: What is the international-expansion skill in Anthropic's claude-for-legal repository?**

It is a reference skill inside the employment-legal plugin, also called the Employment Counsel Plugin, in Anthropic's claude-for-legal GitHub repository. It serves as an implementation-planning framework for international hiring and covers four things. The first is framing the decision between using an EOR (employer of record) and setting up a legal entity. The second is a set of cross-functional triggers for tax, finance and HR. The third is structured briefing requests for outside counsel, and the fourth is a persistent gap tracker. The skill's file is `employment-legal/skills/international-expansion/SKILL.md`.